`display_name` is an optional field in a gateway's `/v1/models` entries, and Claude Code uses it as the entry's name in the `/model` picker when it differs from the `id`. If the field is absent or equals the `id`, the picker shows the model's name when Claude Code recognizes the `id`, and the `id` itself when it doesn't. An entry with the `id` `my-gateway-claude-sonnet-4-6` and no `display_name` appears as `Sonnet 4.6`.